Tired of tracking one more secret, a developer on a vinyl-record marketplace's listing agent hopes to run without encrypting stored credentials. The self-hosted Claude Managed Agents server uses PostgreSQL, and `store.allow_unencrypted_credentials` looks like the way out, since it lets a server start with no key and store credentials in plain text.

Four cases override that setting. `store.credentials_encryption_key`, set through the environment variable `CMA_STORE__CREDENTIALS_ENCRYPTION_KEY` as 32 random bytes in base64, remains necessary when any of these is true:

- The deployment uses Docker Compose.
- `git.allowed_hostnames` is set.
- OAuth credentials are stored without a secret manager.
- The database has had a key at any point.

The marketplace's database was encrypted from its first day, so the key has to stay. The developer also keeps a second copy, because losing or overwriting the only copy means losing the credentials that it encrypted.